**Q: My pull request got merged while Claude Code was watching it after `/ship`. I had auto-merge on, but I never clicked merge and I thought Claude wasn't supposed to. What happened?**

Your code host probably did the merging. With auto-merge or auto-complete on for a pull request, the host merges it once the checks and reviews allow. A watch, which is Claude's ongoing work on the pull request after `/ship` or `/steward`, can bring that moment about without Claude running a merge command. Resolving a review thread is one such action.

To keep the merge in your hands, turn off auto-merge or auto-complete on the pull request before you leave a watch running.